An operations analyst has finished a quarterly presentation in Claude Desktop, which her employer runs through Google Cloud. Her director wants to see it today, and she is looking for a way to pass it along inside the app.

There isn't one. In the Design and Slides beta on Claude Desktop with a third-party provider, announced November 19, 2026, designs and decks can't be shared with other users inside Claude. She can export the work instead and send the file.

The formats depend on the type. Decks export to PowerPoint, PDF, and HTML. Designs, such as wireframes, export to HTML, PDF, and PNG. Since hers is a slide deck, she can give the director a PowerPoint, PDF, or HTML file; PNG is listed only for designs, and PowerPoint only for decks.